Midway through the afternoon, Grace added a rule that bars Claude from pushing to git remotes, after a scare in another project. Soon after, Claude quit following up on her open GitHub pull request.

Claude had been running a watch, which is Claude Code's ongoing work on a pull request after `/ship`'s review or after `/steward`. A running watch stops when a deny rule covers one of the commands it runs, and on GitHub those include `git push`. The `Stopped watching` line gives the reason `a deny rule now blocks a command that the watch runs`. Before v2.1.331, it says `forbids` in place of `blocks`.

To see the rule, Grace types `/permissions` in a terminal session or looks in her settings files. Since she set it, she can remove it. Someone else's rule needs their agreement, and a rule in managed settings needs the administrator.